Twenty was the default number of subagents allowed to run concurrently once Claude Code 2.1.217 shipped on July 21, 2026. The limit existed so that one message could not launch background agents without bound. A user who needed a ceiling other than 20 could override the default with the environment variable `CLAUDE_CODE_MAX_CONCURRENT_SUBAGENTS`.